Thousands of log files pile up at an internet radio service. Support staff ask an agent two sorts of questions: "which log files exist for the jazz channel?" and "which lines mention a timeout followed by a number?" The developer assumed one search tool would answer both.

Claude Managed Agents splits the work across two built-in tools in `agent_toolset_20260401`. `glob` does fast file pattern matching using glob patterns, so a pattern such as `jazz-*.log` answers the first question by matching files. `grep` does text search using regex patterns, so an expression such as `timeout [0-9]+` answers the second by looking at text.

```json
{
  "type": "agent_toolset_20260401",
  "default_config": { "enabled": false },
  "configs": [
    { "name": "glob", "enabled": true },
    { "name": "grep", "enabled": true },
    { "name": "read", "enabled": true }
  ]
}
```

With both enabled, the agent has one tool for locating files and another for searching their contents.